A shared parent build at a cycling-tour agency fixes Jackson, the Java JSON library, at version 2.15 for every service. The developer adding Claude-written itinerary blurbs wants to know whether the Anthropic Java SDK can live with that.

It can, as far as the compatibility range goes. The SDK relies on Jackson to serialize and deserialize JSON, supports 2.13.4 or higher, and brings in 2.19.4 when nothing overrides the default. Version 2.15 is above the minimum.

One caveat remains for staying behind the default. Older Jackson releases contain bugs that can affect the SDK, and the SDK does not include workarounds for all of them. Should the itinerary service hit such a bug, the expected remedy is to upgrade Jackson in the parent build.